A salesperson reading the internal paperwork for a bracket spots a suggestion that rectangular bar would remove most of the roughing. She would like to mention it in the quote, perhaps as a soft hint at the bottom.

The claude-for-manufacturing plugin does not put it there. Its geometry estimate, an internal estimating aid that never goes to a customer, holds such ideas in `cost_down_proposals`:

```yaml
cost_down_proposals:
  - { idea: "Rectangular bar 1.375 x 2.125 in instead of 2.5 in round", why: "Removes most of the profile roughing in op 20", what_it_would_change: "Material line and op 20 run time. Internal only — the drawing calls for MS-4140-BAR round" }
```

The `quote-build` skill places these on the internal sheet only and never inside the customer quote, in any wording. The contract treats a cheaper way to make the part as an idea for the estimator, not a change offered to the customer.